**sec-default README: which children each code-loading variable reaches**

The README of `sec-default`, Claude Code's built-in security mod for organizations, notes that the code-loading environment variables it pins each reach some child processes, not all of them. `BASH_ENV` reaches a bash that is not interactive. `ENV` reaches an interactive shell in sh mode. `NODE_OPTIONS` reaches a Node child. For the `DYLD_` names, such as `DYLD_INSERT_LIBRARIES`, the README says macOS drops them for protected binaries.